A media group owns several publishers, each with its own Claude organization linked under one parent. An analyst collects a separate spend export from every publisher and merges them in a spreadsheet.

The Usage and Cost Analytics API (in beta) can replace that routine. With a `read:analytics` key created at the parent organization level, both the `/usage` and `/cost` endpoints report across the child organizations, meaning those linked under the parent. By default each row sums usage or cost across the children.

Two parameters, usable only with a parent organization's key, change the default:

- `group_by[]=organization_id` gives each child organization its own rows.
- `organization_ids[]` limits the report to the children whose IDs are listed.

An ID that isn't one of the parent's children matches nothing, so if a publisher is missing from a filtered report, the analyst should check the ID she passed.